**What `server_tools.code_execution` and `server_tools.web_search` mean**

`items.capabilities.server_tools.code_execution` and `items.capabilities.server_tools.web_search` are nested attributes in the `anthropic_models` data source of the Anthropic Terraform provider. They say whether a model supports the code execution tool and the web search tool. Each reports true when the model supports at least one version of its tool, which is not necessarily every version. The value is held in a read-only `supported` Boolean inside each object.

```
items.capabilities.server_tools.code_execution.supported
items.capabilities.server_tools.web_search.supported
```